A web hosting company's Claude support chatbot streams its replies, and customers like watching domain setup instructions appear line by line. A bug report then arrives: someone read the first half of an answer, clicked through to the control panel to follow it, returned to the chat, and found the text gone. The front end had drawn each chunk and kept nothing.

The implementation is missing the last of four streaming steps. The first three are using the Anthropic Streaming API, setting up the front end for incoming text chunks, and displaying each chunk as it arrives. The fourth is a mechanism to save the full response, which lets users view it if they navigate away and come back.

A related characteristic of the chatbot's HTTP service is context retention, which maintains the conversation's context across such a departure so the customer can continue where they stopped.